Advice to remove fixed thinking budgets from Claude API requests has an exception: models with no adaptive thinking to switch to. Adaptive thinking is the mode in which `output_config.effort` sets the depth. Until an application changes to a model that supports it, requests to Claude Haiku 4.5 (`claude-haiku-4-5-20251001`) and to the deprecated Claude Opus 4.5 (`claude-opus-4-5-20251101`) should leave their thinking argument as it is, shown here for the Python SDK:

```python
thinking={"type": "enabled", "budget_tokens": 10000}
```

That argument selects extended thinking, the only kind these two models offer, and `budget_tokens` is its depth control.